A technical writer inherits a codebase with almost no explanations in it and wonders whether anyone has measured how well AI models describe code. One published figure comes from JetBrains, the maker of integrated development environments, which uses Claude in Amazon Bedrock. According to JetBrains' internal benchmarks, reported in Anthropic's customer case study, Claude outperformed a popular frontier large language model (LLM) with 19% better documentation generation. The measure was the chrF score, which evaluates text similarity and quality. When the writer cites the number to her team, she should say that it is JetBrains' own internal result and that the rival model is described only as "a popular frontier LLM." The case study adds that, inside JetBrains' development tools, Claude creates comprehensive, accurate documentation for code.